Does this expression actually catch the command? Wojciech, a systems administrator, has drafted one for a new rule and wants to know before he relies on it.

The writing-hookify-rules skill of the hookify plugin (anthropics/claude-plugins-official) says to test a regex pattern before using it in a rule, the markdown file that pairs a pattern with a message. One way is a single Python command:

```bash
python3 -c "import re; print(re.search(r'your_pattern', 'test text'))"
```

Wojciech swaps in his own pattern and a sample string:

```bash
python3 -c "import re; print(re.search(r'chmod\s+777', 'chmod 777'))"
```

The other way is an online regex tester such as regex101.com, set to the Python flavor. That setting matters because hookify patterns use Python regex syntax, so the tester should read the pattern the same way.